A school district's timetable helper, built in PHP, was handed an API key that isn't scoped to one workspace. Nearly all of its Claude requests belong to one workspace, while a single reporting call belongs to another.

The Claude API PHP SDK offers two ways to name the workspace, and they combine. A middleware (a function that can alter every outgoing request) sets the `anthropic-workspace-id` header for the whole client, and its header also reaches the tool runner and the Managed Agents methods. The `workspaceID:` argument names the workspace on one `create()` call, and it still wins over the middleware's header.

So the middleware carries the everyday workspace, and the reporting call overrides it:

```php
$report = $client->messages->create(
    model: 'claude-opus-5-6',
    maxTokens: 1024,
    messages: [['role' => 'user', 'content' => 'Summarize room usage.']],
    workspaceID: 'wrkspc_...',
);
```

The client's `extraHeaders` option is not suited to this header.